**Q: We have lots of background on our teams, tools and processes. Since Claude checks CLAUDE.md first in the productivity plugin, all of that company information should go there, shouldn't it?**

It shouldn't. Under the memory-management skill in Anthropic's productivity plugin, full company context is stored in `memory/context/company.md`. `CLAUDE.md`, the hot cache that is kept under about 100 lines, holds only a quick reference to it.

The skill's sample `company.md` has three tables. Tools & Systems lists each tool with its use and internal name, Teams lists what each team does and its key people, and Processes explains items such as a weekly sync or a ship review.